`generate_tool_call_response()` / `generateToolResponse()` in the Claude SDK tool runner (beta) will run a `tool_use` call whose input is incomplete, even in current releases. Adding the turn with `pushMessages()` or `setMessagesParams()` has the same effect. Older tool runners can run such a call as well, which is a reason to update the SDK. Incomplete calls can close a stream helper's final message when structured outputs fail on Claude Opus 5.6 or Claude Sonnet 5.6. Separately, `run_tools_eagerly` / `runToolsEagerly` can run a complete call before the stop reason is known.